**Keeping per-message notes in the answer**

Reviewers at a browser-automation startup grade each flagged message on its own spreadsheet row, and they dislike collapsing that detail into one overall answer for Anthropic.

The optional `verdicts` field of a Safety Cases API (beta) response carries it. Each entry has an `item_id`, a `determination`, and a `policy_category`, which is a category or `null` and is always `null` with `no_violation`. The case-wide `determination` remains required. In the Python SDK, `None` stands for `null`:

```python
client = anthropic.Anthropic(api_key=os.environ["ANTHROPIC_ADMIN_KEY"])

case = client.beta.compliance.review.cases.respond(
    "rvc_01Hq3Zt8KpWv5NcR2yLbXs7D",
    determination="violation",
    policy_categories=["cyber"],
    verdicts=[
        {"item_id": first_item_id, "determination": "violation", "policy_category": "cyber"},
        {"item_id": second_item_id, "determination": "no_violation", "policy_category": None},
    ],
)
```

Here `first_item_id` and `second_item_id` hold the IDs of two flagged messages. The request closes the Safety Case, so the rows must be final before it goes out.